A contractor sends a backend engineer an .mcpb file, an MCP Bundle (MCPB) that packages a desktop extension. The engineer drags it into Claude Desktop as he always has, and this time it doesn't install.

His company's Owner has enabled the desktop extension allowlist, which Owners and Primary Owners of Team and Enterprise plans use to manage access to extensions. With it enabled, users can't install new desktop extensions that aren't on the allowlist, and they can no longer drag or click to install MCPBs. The sanctioned in-app registry is the only place to download extensions, so the engineer needs the extension allowlisted and must get it from there.

Owners should know one limit. The allowlist does not guard against individuals tampering with local MCP file contents after installation.